**I really do need to drop the advisor partway through a long Claude Sonnet 5.6 conversation. Is there a setting that stops the 400, and can I send it just once?**

There is a setting, but once isn't enough. Removing or changing the Claude API's beta advisor tool invalidates earlier thinking blocks, and the history-editing check rejects that request. The check applies to every account on Claude Opus 5.6, Claude Sonnet 5.6, Claude Fable 5.2 and Claude Mythos 5.2.

To get past it, enable the beta `thinking-binding-controls-2026-08-01` and set `thinking.block_binding.prefix_mismatch_behavior` to `"drop_block"`. Send that on the request that makes the change and on every later request in the conversation. Keep the `advisor-tool-2026-03-01` beta too, so old `advisor_tool_result` blocks are accepted. Omitting the tool while an advisor call is pending is a separate cause of a 400.